Chapter 05 of Anthropic's financial services guide to building autonomous AI agents is titled "Architecture patterns and agentic system design". It says that financial institutions implementing Claude in Bedrock can choose from several architecture patterns, which it describes as proven. Each pattern is designed to address different organizational needs and maturity levels. The chapter treats the patterns as blueprints for deployment, covering a range that starts with simple proof-of-concept implementations and extends to enterprise-wide AI ecosystems.